If an organization on Claude Platform is HIPAA-enabled, one optional extra of Claude's reasoning feature is rejected outright instead of being ignored. The extra is the brief status line that can be shown while Claude thinks through a problem. Requesting it produces a 400 error, because it lacks the HIPAA eligibility that the rest of the thinking feature has. This status line is called thinking titles, and the part of the request that triggers the failure is the beta header `thinking-display-titles-2026-12-01`.